**I've been looking at the Shop plugin for Claude, and I figured it only suggests products and leaves the buying to me. Is that right, or can I actually pay for something?**

It goes further than suggestions. The Shop plugin for Claude recommends products based on your search, and its Claude marketplace listing says that when you're ready to buy, you can "check out instantly with Shop.app". So a search for something like snowproof boots can end in a purchase, with Shop.app as the checkout route. The listing also makes a claim about who benefits from the sale: "Each purchase directly supports brands you love." That statement is the Shop listing's own description of its purchases.